**Q: My OAuth callback just gave me an access token, an expiry and a refresh token for an MCP server. Where does each one go in a Claude Managed Agents vault?**

They go in the `auth` object of an `mcp_oauth` credential (vaults are beta, header `managed-agents-2026-04-01`). In Python:

```python
auth={
    "type": "mcp_oauth",
    "mcp_server_url": "https://mcp.slack.com/mcp",
    "access_token": "xoxp-...",
    "expires_at": "2099-12-31T23:59:59Z",
    "refresh": {
        "token_endpoint": "https://slack.com/api/oauth.v2.user.access",
        "client_id": "1234567890.0987654321",
        "scope": "channels:read chat:write",
        "refresh_token": "xoxe-1-...",
        "token_endpoint_auth": {
            "type": "client_secret_post",
            "client_secret": "abc123...",
        },
    },
}
```

`access_token` and the `expires_at` timestamp sit at the top level beside `type` and `mcp_server_url`. The refresh token belongs in the optional `refresh` block. Include that block and Anthropic renews the access token for you when it expires.